**Looking through devtools on claude.ai, I'd like to know which cookies handle login and how long each one lives.**

Three first-party cookies, meaning cookies from Anthropic itself, have authentication as their purpose. `sessionKey` has a lifespan of 1 month, `sessionKeyV2` lasts 1 hour, and `activitySessionId` lasts 12 hours. All three are used on anthropic.com, claude.ai and console.anthropic.com. Anthropic places them in the Necessary cookies category, which provides the basic functionality of its Services, so they cannot be refused. The similar names can mislead: `sessionKeyV2` is the shortest-lived of the three, while `sessionKey` is the longest.